At two in the morning, an unattended speed test for a school-bus delay notifier on the Claude API turns out to need more passes than the approved money covers, and the person who approved it is asleep.

In a measured latency search, the budget for measuring is set in both dollars and time. It may cover the whole plan, or a smaller plan that says what it leaves out. After approval, the only reason to go back is that the plan has outgrown what was approved, and the request then shows what fits and what would be left out.

With nobody there to ask, the plan is cut to fit the approved budget and the report says so. The developer's overnight job follows that rule: it drops enough work to stay inside the dollars and hours, and the morning report notes the cut.